`COMPOSE_FILE` and `COMPOSE_PROJECT_NAME` describe a customized stack during a Docker Compose restore of self-hosted Claude Managed Agents. If the stack uses extra Compose files, `COMPOSE_FILE` lists every file, including `docker-compose.yml` and any `docker-compose.override.yml`:

```bash
export COMPOSE_FILE=docker-compose.yml:docker-compose.egress.yml
```

If the stack has a custom project name, export it as `COMPOSE_PROJECT_NAME`. Set these in one terminal and run every `docker compose` command of the restore there.